**When the interface collapses tool output**

Claude Fable 5.1 might run a command to "show" the user something that the product never displays. Tell the model that it alone sees the output:

```text
Only you see that command's output — the user's terminal shows at most a few lines of it. If the user needs to read any of it, put it in your reply.
```

Place this note after every tool output that the UI hides. Deliver it as a `role: "system"` entry with `clear_at: "next_user_message"`, a beta feature (header `mid-conversation-system-clear-at-2026-08-21`) called a turn-scoped system message.